Order matters when setting up access to activity events for a Claude Console organization: enable the Compliance API first, then create the key. Turning the API on afterward doesn't give an older key access to the Activity Feed. If an existing key was made too early, create a replacement Console Admin API key and use that one to read the feed.